A law student sharing old exams for a forecast is not supposed to be asked for the professor's name. Claude is instead directed to take the name from the uploaded papers when it appears there, since same-professor exams give the strongest signal, and to fall back on subject and structure for matching when it is absent. The student may still mention the name unprompted. This rule belongs to the exam-forecast skill in the law-student plugin of Anthropic's claude-for-legal repository.